**Steering an automatic tool conversation from Ruby**

An automatic tool loop does not have to run untouched from start to finish. With the Anthropic Ruby SDK's beta tool runner, built by `client.beta.messages.tool_runner`, your code can add a message midway to guide where the conversation goes, for instance from within the `#each_message` block that processes completed messages. A hash with `role` and `content` is passed to the method `#feed_messages`:

```ruby
runner.feed_messages({role: :user, content: "Say 'allow me' instead"})
```